Splitting costs with a customer, so that Acme's Claude organization pays for some calls in a product while the developer absorbs the others, is possible because the payer is chosen separately on each Claude API request. A developer whose organization Anthropic has limited to billing customers can't do this, as self-paid requests aren't available to it. The per-request choice comes from Linked billing, a beta feature of Claude Platform OAuth.